The `fallback_message` entry in a response's `usage.iterations` names the model that a server-side fallback used. On message threads, the beta Messages API feature (header `message-threads-2026-08-12`) that keeps a conversation on the server with one model per thread, this name lets you stay on the fallback model. Start a new thread with `"thread": {"type": "create"}`, set `model` to the model in that entry, and leave `fallbacks` out of the request.